**`include_inherited` set to `false` or omitted**

`include_inherited` is an optional boolean query parameter of Get Slack Workspace (`GET /v1/organizations/claude_tag/slack_workspaces/{id}`), a beta Claude API endpoint for Claude Tag. With the value `false`, or with the parameter left out, the response's `settings` object contains only what the Slack workspace itself stores. A null in that object has a specific meaning: the setting is not set on the workspace, and its value is inherited.